**Where do I actually create a Zoom app and get its credentials? Short version, please.**

The Quick Start in the zoom-general skill, part of the partner-built Zoom plugin for Claude in the anthropics/knowledge-work-plugins repository, gives five steps. Open marketplace.zoom.us, which is the Zoom App Marketplace. Click **Develop**, then **Build App**. Select the app type; the skill's file references/app-types.md is a decision guide for that choice. Configure OAuth and the scopes. Finally, copy the credentials into your application. The OAuth credentials that the skill treats as a prerequisite are a Client ID and Secret, and its references/scopes.md file is an OAuth scopes reference if you are unsure what to configure in the fourth step.